A firm's standard stress scenarios replay past market events, and risk committees can review agent-proposed scenarios beside them. The agents come up with scenarios that are new and coherent, put every one through the firm's risk engine, and account for the positions driving profit and loss (P&L). Anthropic covers this approach in "The AI investment firm", in the use case on designing and testing new stress scenarios.